**Q: I've set up a fair number of connectors and like to know the tool surface before adding one. What tools does the SuperMe connector expose to Claude?**

The SuperMe connector for Claude provides ten tools. Judging by their names, they fall into four groups:

- Asking: `ask`, `ask_read`
- People: `people_search`, `people_profile_read`
- Files: `file_upload`, `file_read`
- Work groups: `work_group_list`, `work_group_create`, `work_group_update`, `work_group_delete`

Work groups have the largest set, with four tools named for listing, creating, updating and deleting. Asking, people and files have two tools each. SuperMe is the marketplace connector whose listing describes asking experienced people business questions, searching profiles and work groups, and talking to individual profiles or your own.